A grant-writing agent on the Claude API refreshes the funder's criteria in its system prompt whenever the user uploads a new draft. The developer accepted the extra cache cost, assuming money was the only thing at stake.

On models that run the preserved-thinking check, the model's earlier reasoning is at stake too. The check ties each thinking block to the conversation that produced it. An edit to `system`, `tools` or earlier messages invalidates those blocks, and these are the same edits that restart the prompt cache. Where the check is enforced, such a request is rejected by default.

One discipline protects both cache and reasoning: keep `system` and `tools` fixed for the session and treat `messages` as append-only. Updated criteria then arrive as appended content. Which models run the check changes with releases, and Anthropic's Preserved thinking documentation has the current list.